**Q: Isn't Claude's Benchling connector really just for wet-lab folks? I'm a computational biologist.**

Computational biologists and informatics teams are one of the audiences the Benchling integration in Claude is meant for. It suits two needs in particular. The first is asking governance questions. The second is assembling curated datasets from Benchling, which you can then use for deeper analysis or share across teams. Claude's queries can reach experimental results, study data, notebook content and structured records such as registry items, inventory and templates, with results limited by the access permissions already set in Benchling.